**A setting looks empty on a Claude Tag channel**

You fetch a Slack channel with Get Slack Channel and one setting arrives as `null`. The channel may be inheriting that setting, since a plain request reports only what is stored on the channel. To learn whether Claude is on there, read what applies in the channel instead of interpreting the `null`. In the beta Claude Tag API (Claude Enterprise only), this stored-only view is what you get without `include_inherited`, spelled `IncludeInherited` in C# and Go and `includeInherited` in Java and PHP.